`InternalServerError` catches every 5xx response, such as 500, 504, and 529, in both the Claude Python SDK and the Claude TypeScript SDK. The two SDKs also share their names for single statuses. Python keeps the classes in the `anthropic` package, and TypeScript exposes them as properties of `Anthropic`.

| Class | Status |
| --- | --- |
| `BadRequestError` | 400 |
| `AuthenticationError` | 401 |
| `PermissionDeniedError` | 403 |
| `NotFoundError` | 404 |
| `ConflictError` | 409 |
| `ContentTooLargeError` | 413 |
| `UnprocessableEntityError` | 422 |
| `RateLimitError` | 429 |
| `GatewayTimeoutError` | 504 |
| `OverloadedError` | 529 |